An independent bookshop lets Claude tidy its stock records on a desktop that also holds the distributor's ordering app and a mail client. The owner wants a say before any order is placed or any email leaves, and the developer goes looking for a "purchase" or "send" action to intercept.

The computer toolset in the Claude Python and TypeScript SDKs (beta) has no such action. Placing an order or sending a message arrives as an ordinary `left_click`, `type`, or `key` call. The `confirm` callable, which approves or refuses each call, receives the tool and its input, such as a coordinate or some text. It does not receive the screen.

So the developer chooses which tools need approval by looking at the applications Claude can reach. With ordering and mail within reach, clicks and keyboard input both warrant a person's approval. Installing only the applications the task needs narrows what a click can do.